On Monday a case in the eval for a Claude-powered fitness-plan generator passed. On Tuesday, with identical code, it failed. The developer can't tell which result to write down.

Model outputs vary from run to run, and eval hill-climbing answers this with reps per prompt: repeating each prompt tightens the score estimate. It is especially worthwhile on a small set or when the budget has room. The count is a deliberate choice, not a silent default. With more than one rep, results are recorded as "k of N reps passed" instead of a single pass/fail.

One limit applies. Reps tighten only the noise they re-sample. If the runner builds a generated artifact once, say an exercise catalogue, and reuses it across reps, the variance of that build is left untouched.